Marcus owns a landscaping company and leaves the technical side to his nephew. When Marcus asks to bring an extra app into his marketing campaign, the nephew has one question: will Claude write custom code against that app's API, code he would then have to maintain?

The canva-creator skill in Anthropic's Small Business plugin answers this directly. Canva-creator executes a campaign from an approved brief, and for a tool that isn't connected or listed it has Claude offer the `build-connector` skill. According to canva-creator, `build-connector` works in a fixed order. It first checks the connector directory for the tool. If the tool is not there, it connects the tool through Zapier. It never hand-builds against a raw API. So the nephew can expect one of two outcomes, a connector from the directory or a Zapier connection, and no custom integration against the app's raw API.